**I'm new to all this. People on my team like the Claude desktop app, and we already have Amazon Bedrock. Can the two be connected, and where would our prompts go?**

They can, and the setup is called Claude Desktop on Amazon Bedrock. It is the Claude desktop app pointed at your company's own Amazon Bedrock. As a result, both the prompts that people type and the outputs that come back stay inside your company's AWS boundary. Anthropic's webinar "Enterprise Transformation with Claude on AWS: Paths to Production" lists deploying Claude Desktop on Amazon Bedrock as one of its four paths for running Claude on AWS.